Who puts a memory store's files in front of a Claude Managed Agents session? On cloud environments Anthropic does, through a live FUSE mount. On self-hosted environments the SDK worker does (Python, TypeScript or Go only, and not on Claude Platform on AWS or Claude Models on Google Cloud (Anthropic managed)), by downloading a working copy and keeping it synced. Attaching the store looks identical in both cases, and the limit is 8 stores per session. The session-create parameter is `resources`:

```python
resources=[{"type": "memory_store", "memory_store_id": ..., "access": "read_only"}]
```